For a weekly briefing, a law firm librarian needs collections of records and not single ones: recent patent cases, the lawyers at a given firm, a case's dockets. He asks which tools in his firm's Claude setup are built for lists.

The Ex Parte connector has nine listing tools, each starting with `list_`:

```
list_case_dockets
list_entity_analytics
list_entity_cases
list_itc_attachments
list_law_firm_attorneys
list_patent_records
list_recent_cases
list_reports
list_bookmarks
```

By name, `list_recent_cases`, `list_law_firm_attorneys` and `list_case_dockets` match his three needs. He should keep in mind that the connector reads existing reports and does not generate new ones or automatically update court dockets. It is used with an Ex Parte Enterprise account that has MCP enabled, and record permissions and document availability apply.